**Q: Customer says the Linked billing page gave them no organization to choose, and our app logged `access_denied` when they came back. They swear they didn't cancel. What happened?**

That matches the case of a person with nothing they can link. In the Linked billing beta of Claude Platform OAuth, approval requires the Admin or Billing role in a Claude organization that is eligible to link. When the person holds neither role in any eligible organization, the approval page has no organization to offer. Going back to your app from there delivers `access_denied`.

Check two things with the customer: whether the signed-in account has the Admin or Billing role, and whether the organization in which it has that role is eligible to link.